**Q: Is there a way to make Claude aware of the timeout when it runs slow code in the code execution tool? I'd like it to plan long jobs around the limit.**

Yes. Use the code execution tool version `code_execution_20260521`, which the Claude API added on June 11, 2026. The code execution tool lets Claude run code in units called cells, and each cell has a 90-second execution time limit. This version states that limit in the tool description, so Claude can budget long-running cells with the limit in view. The change is about disclosure: the 90 seconds per cell are now spelled out where Claude can read them. You don't need a beta header to use `code_execution_20260521`.